**The response `model` field under fallback**

The `model` field of a Claude API response holds the model that actually answered, which is not always the model that was requested. When a request names Claude Fable 5, a safety classifier blocks it and the fallback serves the turn, `model` reports Opus 4.8. In the Anthropic Python SDK the value is read as an attribute of the returned message.

```python
print(f"served by: {message.model}")
```

Here `message` is the result of `client.beta.messages.create`.